`evaluated_permission` on a Claude Managed Agents (beta) `agent.custom_tool_use` event decides whether a workflow-following client runs the tool as the call arrives. Only the value `"allow"` leads to immediate execution and an answer. The client passes `event.name` and `event.input` to its own tool code, which returns the result as text. In this Python case, `call_tool()` is a function you write:

```python
case "agent.custom_tool_use" if event.evaluated_permission == "allow":
    result = call_tool(event.name, event.input)
```